If Chat and Cowork figures in an Enterprise organization's reports appear to fall while the new unified Claude experience rolls out, check whether the sum includes the experience's own line. Spend, tokens, and messages from members with access to that experience are filed separately, and adding the Chat and Cowork unified line restores the full total. Headcount shouldn't be summed across products, since the same person may show up in several of them; the overall active users count is the right figure for the number of people.